**Listing only the extra Compose file is not enough**

A stack of self-hosted Claude Managed Agents might add `docker-compose.egress.yml` to its base file. For the upgrade, the terminal needs the complete list of files, so `docker-compose.yml` belongs in it too, as does a `docker-compose.override.yml` if one exists. The list goes in `COMPOSE_FILE`, for example `export COMPOSE_FILE=docker-compose.yml:docker-compose.egress.yml`. A stack that was given its own project name also needs that name exported as `COMPOSE_PROJECT_NAME`.